**Q: A teammate built a handy plugin under her own account. Can I add it to our Claude Tag Bundle? Which plugins are eligible in general?**

A member's own plugin can't be added. In the Claude Tag API (beta, Claude Enterprise only), an added plugin must be owned by your organization or published by Anthropic, and content scanning must not be withholding it.

Plugins from a marketplace that Anthropic publishes have further conditions. Your organization must not have hidden that marketplace, and some of these plugins first need the marketplace added or the plugin approved in claude.ai. Failing any of these returns `400` with `plugin_not_available`. Conditions on group settings, administrator settings and skills apply as well.